Viktor, a site reliability engineer at a game studio, is writing the error handler for a bot that clears Claude's data for finished playtest channels in Slack. He has covered 400, 403 and 404, and a colleague asks whether any other status has its own named code.

One does. The Claude API's beta Remove Slack Channel endpoint for Claude Tag, `DELETE /v1/organizations/claude_tag/slack_channels/{id}`, can return HTTP 409 with the code `slack_channel_set_up_settings_conflict`. The code is the value of `error.details.error_code` in the response body, so Viktor adds a branch that matches status 409 and that exact string. The bot records the channel's `slch_` identifier with the code and does not count the channel as removed. A default branch handles the general HTTP errors, which any method can also return.